**Can our subsidiary's Anthropic org reuse our bucket and KMS key?**

*We set up an S3 bucket for Enterprise Frontier Safeguards last month. A subsidiary with its own Anthropic organization lives in the same AWS account, and I'd love to avoid duplicating resources.*

The AWS account can be shared; the bucket and the key can't. For customer-owned storage in Enterprise Frontier Safeguards (EFS, in beta), several Anthropic organizations may use one AWS account. Each organization, however, needs a bucket of its own, and each of those buckets needs its own KMS key. Using a bucket also ties it to a single organization, so the bucket your organization uses belongs to your organization. Create a second bucket with a second KMS key for the subsidiary.